Scientists at one carbon removal company can concentrate on advancing its technology because much of the routine work that consumed their time has been eliminated, according to its Head of Product, Kevin Niparko. At the same company, dedicated Slack channels carry employees' AI discoveries and teams try out new use cases, habits that followed a company-wide AI initiative started by leadership six months before Anthropic's case study. The company, which uses Claude, is Charm Industrial.